A librarian's MCP tool updates thousands of catalog entries one after another. When someone calls off the job halfway, he wants the loop to stop rather than carry on to the last entry.

This is cancellation. The server-capabilities reference of the `build-mcp-server` skill, part of the `mcp-server-dev` plugin in anthropics/claude-plugins-official, says that long tools should check the `AbortSignal` that the SDK provides. In TypeScript it is available as `extra.signal`, and the handler tests `aborted` before each item and throws if it is set:

```typescript
async (args, extra) => {
  for (const item of items) {
    if (extra.signal.aborted) throw new Error("Cancelled");
    await process(item);
  }
}
```

If he writes the tool in Python with fastmcp, cancellation is handled through asyncio cancellation. No explicit check is needed there, on the condition that the handler is properly async.